Weekly sessions with a tenant-and-landlord repair-tracking assistant pile up into one enormous thread, and its developer has been deleting the oldest twenty messages by hand whenever the thread grows. Details about earlier repairs vanish with them.

Threshold compaction, a beta feature of Claude Platform also called compaction at a token threshold, replaces that trimming. It is the automatic kind of compaction. The developer sets a token threshold on ordinary Messages API requests, and once input tokens reach it, the API summarizes older context partway through that same request. In Python:

```python
response = client.beta.messages.create(
    betas=["compact-2026-01-12"],
    model="claude-opus-5-6",
    max_tokens=16000,
    messages=messages,
    context_management={
        "edits": [
            {
                "type": "compact_20260112",
                "trigger": {"type": "input_tokens", "value": 150000},
            }
        ]
    },
)
```

The trigger `value` must be at least 50,000 tokens. Earlier repairs now carry forward as a summary instead of being deleted outright.